Late on a Friday, Kwame edits a setting meant to stop risky cloud calls, types `secret` where `secrets` belongs, and finds that his proxy won't come back up. This is expected behavior for Claude Code's self-hosted Agent Proxy: if `SELF_HOSTED_AGENT_PROXY_BLOCK_DANGEROUS_CLOUD_CALLS` contains an unknown value, the proxy doesn't start.

The variable adds best-effort blocks on calls that sessions make as the proxy's cloud identity. It accepts `all`, or a comma-separated list drawn from five types: `secrets`, `credentials`, `compute`, `storage`, and `read-only`. A valid list looks like `secrets,credentials`.

Kwame fixes the spelling, then considers whether `all` would suit his sessions. It is the preferred value where it can be used, because a call of one type can lead to access that another type blocks.